`[model knowledge — verify]` is the marker that applies to every citation in the California plausibility-band file of Anthropic's legal-clinic plugin, `legal-clinic/references/plausibility-bands/CA.md`. That file lists rough deadline ranges with the statutes and rules that govern them. A citation keeps this status unless the supervisor has replaced it with a connector-retrieved or user-provided source. Until such a replacement is made, the cited rule still has to be verified.